**Why a task that asks questions gets cancelled outside the terminal**

Declining a question, or never seeing a form or prompt for it, leads Claude Code to request cancellation from the server when an MCP task (a long job that a Model Context Protocol server runs itself) needs input in VS Code or a local desktop app session. Running these tasks in a terminal session is the recommended route. Tasks from a claude.ai connector in the desktop app fall outside this behavior. The way to avoid the cancel request while staying in VS Code or the app is to set an `Elicitation` hook that accepts the request.